**In the conversation or on the site: where Claude Academy activities happen**

The Claude Academy connector lets Claude read Anthropic's learning site inside a chat, but some activities still belong on academy.claude.com.

| Activity | Where it happens |
|---|---|
| Reading a regular lesson, tutorial, or use case | In the conversation; `get_content` returns it in full |
| Surveying a course | In the conversation, as summary, objectives, and ordered lesson list |
| Reading with images | In the interactive card from `show_content`, in apps that support it |
| Most exercises | In the card, when using a recent version of the desktop app or of Chrome on a computer |
| Exercises that can't run in the card | On the site, through a link on the card |
| Videos, quizzes, quick checks, members-only lessons | Outside the card |
| Progress and completion badges | On the site, after signing in |

Several details explain what you will notice in practice. A lesson that arrives as an outline is a quiz or is members-only, so the connector carries its summary, objectives, and outline but no text; follow the link to open it.

Not every app can display the card. Those that can't receive the item's text and link instead. Where cards work, a direct request such as "Show me that lesson" usually prompts one, and Claude may ask permission first.

Exercise answers in the card are temporary. They clear when you switch lessons or close the card.

Badges and progress are absent from the conversation because the connector reads only public learning content.